**`cache_control` markers and gateways**

`cache_control` is the marker Claude Code uses for prompt caching, and it has no beta header pairing. Claude Code attaches it to `system` blocks and to `messages` entries, including `role: "system"` entries appended mid-conversation. An LLM gateway must forward the marker unchanged wherever it appears and must not convert block-form `system` or message content into plain strings. Breaking this raises no error. Instead, every turn of the conversation bills as uncached input, which shows in `usage` as high `input_tokens` with little or no cache activity.